# Troubleshooting: a Safety Cases poller misses items or gets a 400

These entries cover jobs that poll the Safety Cases API, which is in beta as part of Anthropic's Compliance API. Safety Cases are cases that Anthropic sends your organization to answer, and Safety Notices are messages from Anthropic about those cases or about the organization.

**The job stops early and items are missing.**
Check the loop's exit condition. Lists of Safety Cases and of Safety Notices both return `data` and `next_page`. A page with few entries, or none, isn't necessarily the last. Keep sending `next_page` as `page`, and stop only when `next_page` is `null`.

**A request with `page` returns 400.**
The token may come from an earlier run, or the request's filters or order may have changed. The API refuses `next_page` with a 400 error when filters or order differ, and the value is valid only within a single list result. Begin each run without it.

**Closed Safety Cases still show as open locally.**
Look for a filter on `created_at`. It overlooks a Safety Case that closes or gets a Safety Notice after your first read, and it can even skip a new one. Switch the filter to `updated_at`.

**The Safety Notice poller can't find `updated_at`.**
Safety Notices don't have that field, nor an `order_by`, and they never change. Poll `GET /v1/compliance/review/notices` with `created_at[gte]` and `order=asc`, and keep the largest `created_at` you've read. If the same notice shows up twice, match on `id`, since results can repeat.

**An open Safety Case got no reminder.**
This can be expected. A Safety Case with no file in your Case bucket, the bucket in your own cloud account where Anthropic can write Safety Case files, gets no automatic reminder. Track open Safety Cases by polling the Safety Cases themselves.